**Q: If I want to refresh the prompt cache during a long async tool wait, which request exactly do I send?**

Send the previous request again, meaning the one that Claude answered with the wait call, and set `max_tokens: 0` on it. The wait call is Claude's call to the wait tool, made while an async tool is still working.

Timing decides whether this helps. On the Claude Messages API, a wait that outlasts the cache's lifetime loses the cache, so the repeated request has to go out before the cache expires.

One limit applies: some requests can't use `max_tokens: 0`. The technique falls under pre-warming the cache, so check your request against that feature's restrictions before you build your wait loop around it.